Before Monday's meeting, Hye-jin, a sales director, wants to understand why one region's figures look different from the rest. The numbers already sit in her company's Pigment workspace. She has nothing to build and only needs to dig into what is there.

In the Pigment plugin for Claude, this is the job of the analyzing-pigment-data skill. Its description is firm about when it applies: "Always use this skill when querying, exploring, or analyzing existing data in a Pigment workspace." Hye-jin's question is an analysis of existing data, so it lands squarely here.

The skill's coverage includes the analysis workflow, query formulation, data concepts, analysis patterns and ambiguity handling. That last topic is relevant if her question could be read in more than one way.